**Q: I'm designing the logging for a new Claude chatbot. What should I store now so that a future Access Transparency event can be tied to a conversation?**

Save the `id` from every Messages API response (the `msg_...` value) next to your own metadata, such as the application, end user, or conversation that produced the request. Access Transparency's `anthropic_access` events, which record views by Anthropic personnel, carry that same message ID in `resource_details.id`. When an event arrives, join the two. In this SQL example the tables are your own, and `resource_id` holds the event's `resource_details.id`:

```sql
SELECT r.application, r.end_user, r.conversation
FROM access_events e
JOIN request_log r ON r.message_id = e.resource_id;
```

The matching row shows exactly which request was viewed.